**Q: Our users upload a receipt, the agent pulls out the data, and that's the whole job. What's a sensible way to host the Claude Agent SDK for that? And can the user still chat with it midway?**

Use the ephemeral session pattern: spin up a container for each user task, then destroy it once the task is complete. It is the best fit for one-off work, and invoice and receipt extraction is one of its typical workloads, along with investigating and fixing a bug, translating a document, and transforming media.

Ephemeral doesn't mean non-interactive. The user can keep interacting with the AI while the task is still in progress. The container goes away only after completion.